**A three-hour program for scientists learning to work with AI**

A scientist who wants structured training in approaching research work in an AI-fluent way, and who can set aside roughly 3 hours, can find it on Claude Academy. The material is divided into 40 lessons. Anyone hoping for a credential should know that no completion badge is offered. The name of the program is AI Fluency for Scientists, and it is in beta.